Reviewing a contractor's pull request for a webinar page, Dmitri sees a block of setup options and wants to know what each one does before approving it.

The block is `ZoomMtg.init()` from Client View, the full-page option of the Zoom Meeting SDK for Web. The quick start in the Zoom plugin's zoom-meeting-sdk-web skill uses these options:

```javascript
ZoomMtg.init({
  leaveUrl: 'https://yoursite.com/meeting-ended',
  disableCORP: !window.crossOriginIsolated,
  patchJsMedia: true,
  leaveOnPageUnload: true,
  externalLinkPage: './external.html',
  success: () => { /* join here */ },
  error: (err) => { console.error('Init error:', err); }
});
```

`leaveUrl` is where the user is redirected after leaving. Setting `disableCORP` from `window.crossOriginIsolated` auto-detects SharedArrayBuffer, which HD video, gallery view and virtual backgrounds require. `patchJsMedia: true` auto-applies media dependency fixes, `leaveOnPageUnload: true` cleans up when the page unloads, and `externalLinkPage` names a page for external links. The `success` and `error` callbacks report the result.